**We account in euros. What does the budget object for a Claude Managed Agents session look like, and can I write `EUR` in it?**

No, `USD` is the only supported currency. The `currency` field takes an uppercase ISO-4217 code, but that code has to be `USD`. The session budget, a hard spend ceiling, is passed as `budget=` when the session is created, shown here in the Python SDK:

```python
session = client.beta.sessions.create(
    agent=AGENT_ID,
    environment_id=ENVIRONMENT_ID,
    budget={
        "type": "limit",
        "max_list_cost": {"amount": "2500", "currency": "USD"},
    },
)
```

`type` is always `"limit"`. The `amount` is an integer string in cents, so `"2500"` sets a cap of $25.00. If your own limit is in euros, convert it to US cents before building the object.